An aquarium-care app lets hobbyists choose a Claude model from a dropdown. Its developer keeps a hand-written list of the models whose replies may carry reasoning before the answer, and she suspects the list has gaps.

The reasoning comes in thinking blocks, and these model IDs support them:

- Fable: `claude-fable-5-2`, `claude-fable-5-1`, `claude-fable-5`
- Mythos: `claude-mythos-5-2`, `claude-mythos-5-1`, `claude-mythos-5`, `claude-mythos-preview`
- Opus: `claude-opus-5-6`, `claude-opus-5-5`, `claude-opus-5`, `claude-opus-4-8`, `claude-opus-4-7`, `claude-opus-4-6`, `claude-opus-4-5-20251101`
- Sonnet: `claude-sonnet-5-6`, `claude-sonnet-5-5`, `claude-sonnet-5`, `claude-sonnet-4-6`
- Haiku: `claude-haiku-5-5`, `claude-haiku-4-5-20251001`

Two entries are easy to mistype because they end in a date: Claude Opus 4.5 is `claude-opus-4-5-20251101`, and Claude Haiku 4.5 is `claude-haiku-4-5-20251001`. With any model on the list, her code has to allow for a Claude API response that has no thinking blocks, one, or several in a row.